Anthropic trains its own technical staff with hands-on sessions, and on 20 May 2026 it offered those same sessions, adapted for attendees, in London. Participants could ship their first managed agent and give it memory, write evals (evaluations) that move the score, compose multi-agent systems, and test it all in a live agent battle. These sessions formed the workshop track of Code with Claude London: Extended.